# Worked example: setting up office hours with Champion Kit

A Claude Code champion wants to hold office hours for her team and uses the Champion Kit plugin in the Claude desktop app.

**Installing.** She opens the **Code** tab, starts a local session, clicks **+** next to the prompt box and selects **Add plugins**. Had the menu shown **Plugins**, she would have selected that and then **Browse plugins**. She finds `champion-kit`, chooses her user account as the scope, which is the usual choice, and types `/champion-kit:` to see the commands.

**Picking the play.** The plugin groups three commands under "Run a play". `/champion-kit:hackathon` plans a hack day, either from the real backlog or as open-ended creative play with starter ideas. `/champion-kit:patterns` looks for repeats worth turning into rules or skills and for good practices worth spreading. Her need matches the third:

```
/champion-kit:office-hours
```

This command sets up the office hours, builds the agenda and writes up the answers. It can also put them on her calendar, if her connector allows it and she approves.

**The calendar event.** The plugin's instructions say never to send a message to anyone, and this event is the single exception. Three conditions apply. The event is created only with her own calendar connector, only after she approves the exact event, and only with the people she names. If she names two teammates, nobody else is added.

**Notes and invites.** Suppose she also wants a note announcing the sessions. The plugin treats notes and invites as drafts, so she edits the text and sends it herself.